A configuration file from a Claude Fable 5.1 or Claude Opus 5.5 deployment may still hold the effort value that worked best there. Leaving it in place after switching to Claude Fable 5.2 is risky, because the same level can produce a different amount of thinking on the new model. What stays constant across Claude models is the ranking of the levels. Effort is the setting behind thinking, tool calls, turn time, and tokens, and the way to find the right value again is a fresh effort sweep against your own evals.